### How strictly does the Anthropic Go SDK follow SemVer?

**Question:** Evaluating this SDK for a long-lived service. Strict SemVer or not?

**Answer:** Mostly, with stated exceptions. The Anthropic Go SDK generally follows the SemVer 2.0.0 conventions, and backward compatibility is taken seriously so that upgrades go smoothly. Still, a backward-incompatible change may ship as a minor version when it isn't expected to affect the vast majority of users in practice. A service that relies on unusual behavior could fall outside that majority.

The other exception covers library internals that are technically public but aren't intended or documented for external use; those can also change in a minor release. For a long-lived service, run your tests on minor upgrades as well as major ones.